The tax number field on a Xero contact record serves as the W-9 signal for the tax-season-organizer skill in Anthropic's small-business plugin. When the field is empty, the skill treats the contact as having no W-9 on file. In year-end mode it captures four things for each contact: name, whether a tax ID is present, total paid and payment dates. The guide's worked example, given for shape only, includes this line:

```
M. Okafor               USD  2,850   no tax ID — collect W-9
```